**What can I customize in Claude Code's security-guidance plugin, and can I use a config file to switch off a built-in check that annoys me?**

There are two extension points. A Markdown guidance file, `.claude/claude-security-guidance.md`, feeds the model-backed reviews that run at the end of each turn and on Claude's commits and pushes. A YAML or JSON patterns file, such as `.claude/security-patterns.yaml`, feeds the string match that runs on each file edit.

Both files are additive: they add checks and cannot disable built-in ones. Built-in checks can't be removed individually, but a whole layer can be turned off with an environment variable. For example, `ENABLE_PATTERN_RULES=0` disables the per-edit pattern check.